**The "account" route prompt in the Claude Cookbook routing example**

In the Claude Cookbook recipe "Basic workflows" (December 19, 2024), "account" is the route whose prompt begins "You are an account security specialist." A route is a team-specific prompt that the Python routing example selects after analyzing a support ticket. Following the guideline on opening words, the prompt continues:

```
2. Prioritize account security and verification
3. Provide clear steps for account recovery/changes
4. Include security tips and warnings
5. Set clear expectations for resolution time

Maintain a serious, security-focused tone.
```

Anthropic offers the example as a demonstration of routing, not as production code.